A bakery's ordering bot turns chat messages into JSON orders by handing Claude a schema as a plain dictionary. The call worked on 0.x of the `anthropic` Python SDK and breaks on 1.x.

In 1.x, a raw dict or TypedDict given as `output_format={...}` has to move under the `format` key of `output_config`. Here `Order` is the bot's Pydantic model:

```python
# Before
client.beta.messages.create(..., output_format={"type": "json_schema", "schema": Order.model_json_schema()})

# After
client.beta.messages.create(..., output_config={"format": {"type": "json_schema", "schema": Order.model_json_schema()}})
```

The schema dict itself is unchanged. If a call already passes `output_config`, for example to set `effort`, the developer adds `"format"` to that existing dict so both keys sit side by side. For this bot, `client.beta.messages.parse(..., output_format=Order)` is usually the better form, since that helper takes the class directly.